Reset App Data in Claude Desktop gained a wider reach in v4.16336.0 (2026-11-03): before it resets, it also deletes the signed-in account's Cowork tasks from Anthropic servers. This happens where its confirmation dialog says so. The same release renamed a menu item under Help > Troubleshooting, so that Delete Cowork VM Sessions and Restart became Delete Cowork Data and Restart.